The advisor's model is left out when the API verifies model support for a new Claude Managed Agents (beta) session with async tools. What does get verified is the agent's model, with configuration overrides applied, plus the model of every predefined agent on the agent's list, started or not. If one of these lacks support, creation fails with a 400 whose message identifies that model and contains `does not support async tools`.